A newsroom's engineers have written their own process to pick up agent jobs and run archive-search scripts on newsroom servers. They use Claude Models on Google Cloud (Anthropic managed). The `sk-ant-oat01-...` key they generated in the Console gets them nowhere, and someone proposes granting administrator rights.

That process is the worker for a self-hosted Claude Managed Agents environment. On this platform, Console-generated environment keys don't work. The worker authenticates with Google Cloud credentials, and its identity needs the `roles/claude.user` role on the project.

Granting `roles/claude.admin` would also let the worker function, but that role adds organization-level access. Since `roles/claude.user` is sufficient for the worker, it is the narrower choice. The engineers should drop the environment key, switch the worker to Google Cloud credentials, and grant `roles/claude.user`, keeping in mind that the role covers every workspace in the project.